An incoming Zoom webhook is verified through webhook secrets/signatures, and the Server-to-Server (S2S) OAuth token plays no part in that check. Zoom pushes the webhook to your endpoint, while the S2S token serves the calls your backend makes to the Zoom REST API. Calling the REST API and ingesting webhooks therefore sit on separate authentication planes. This clarification comes from the partner-built Zoom plugin in Anthropic's knowledge-work-plugins GitHub repository, in its use-case guide "Server-to-Server OAuth With Webhooks."